**Don't sit on a wait call when server work is unfinished**

An application with async tools can hold a wait call, which is Claude's call to the wait tool, but not in every case. Holding is ruled out when the Claude Messages API response also has an unfinished server tool or MCP connector call and Claude is asking for tool results. Send a single `user` message covering all of the response's `tool_use` blocks. It may include a running result as a call's first result, plus late results that earlier async calls have produced. This handling belongs to responses whose `stop_reason` is `tool_use`.